**The three results of `auto` in Claude Managed Agents**

`auto` is the Claude Managed Agents permission policy under which the server assesses every tool call separately. A call ends in exactly one of three ways: it runs, it is denied, or it pauses for the client's approval. The assessment weighs the input of that call together with the session's content up to that moment. A tool therefore has no fixed verdict, and a pair of calls to `bash` may receive different treatment.